**I saved a salary-threshold answer from wage-hour-qa a while back. I figured the skill keeps an eye on it and would let me know if the number moves. Does it?**

It does not. The wage-hour-qa skill in Anthropic's claude-for-legal repository (employment-legal plugin) states that it does not track when an answer changes. If a threshold indexes, meaning it is adjusted over time, or if the law shifts, the answer you saved goes stale. The skill's instruction for that situation is "Re-ask for current." Run `/wage-hour-qa` with the same question again, and Claude is directed to research the currently operative rule for that jurisdiction and cite it. The skill also cautions that many wage-hour rules index or change year over year, so ask again before relying on an older answer about a threshold.